**Worked example: finding the most active groups with Analytics Chat**

Suppose an administrator at an organization on the Claude Enterprise plan wants to know which groups are most active in Claude. One approach is to click through dashboard tabs or export the data. Analytics Chat offers another, which is to put the question to Claude in plain language. Anthropic announced the feature's general availability on the Enterprise plan in a Claude changelog entry filed for IT and admins, and that entry uses this same question about the most active groups as its illustration.

The administrator begins by selecting Analytics in the left sidebar of Claude and then the Analytics Chat tab. There, the administrator asks which groups are most active, and Claude answers.

If the answer raises a further question, there is no need to begin again. Analytics Chat keeps the context of the conversation for follow-up questions, so the administrator can ask a narrower question that builds on the first and drill further into the data.

Group activity is one example of what can be asked. According to the changelog, Analytics Chat takes questions about an organization's adoption, spend, seats, connectors or skills, so the administrator could use the same tab to ask about any of those five subjects.